**Q: What exact condition should gate tool execution in a hand-written Claude API agent loop?**

Execute tool calls only when the response's `stop_reason` is `tool_use`. If you stream, also wait for the `message_stop` event. The presence of a `tool_use` block (Claude's request to call one of your tools) is not enough evidence: a stream helper's final message can end with such a block whose input is incomplete. On Claude Opus 5.6 and Claude Sonnet 5.6, a response can stop with `schema_enforcement_failed` when output never matches the schema, and tool calls in it must not run.

Passing the gate doesn't promise a particular number of calls. A successful response can contain fewer tool calls than Claude made, so work from the blocks that were actually returned.